**One install on our Claude Enterprise MCP tunnel is idle and another has an expired CA. Does that block us from revoking an unused CA, since everything has to pass a tool call test?**

Neither install blocks you. An install needs no tool call test if it serves no requests or if its certificate authority (CA) is revoked or expired. Its CA still stays on your list of CAs in use, though, so keep both fingerprints there when the Owner compares the list with **Certificates**.

Every other install must pass the test on the CA that stays, and no CA replacement may be under way. A replacement that stopped at the limit of two CAs isn't considered under way. On a research preview tunnel, these rules apply only on release 3.0.0 or later.